A five-stage workflow for AI coding agents, running from UI design through technical design, writing, review and finally verification, is available in the Claude plugin marketplace. The developer describes the process as portable and ships it as ten components: five skills that cover the stages and five agents that take on roles. The plugin that packages this workflow is Harness Loop by Thinh Le.